**Memory tool: key principle of the multisession pattern**

The key principle of the multisession software development pattern, a way of using the Claude API's memory tool for projects spanning several agent sessions, has two parts. Work on one feature at a time. Mark a feature complete only once end-to-end verification confirms that it works; having written the code does not qualify. Following both parts keeps the progress log, the memory file that tracks what is done and what comes next, accurate from session to session.